After a small settings change, a game studio's build-triage agent began using a tool that the team had switched off weeks earlier. The developer had sent an update containing only the one toolset setting she wanted to alter, assuming the rest would be merged.

Claude Managed Agents on Amazon Bedrock (beta) does not merge here. An agent update replaces the agent's `tools` field. Her request omitted the `configs` entry, the per-tool setting, that disabled the tool, and leaving out such an entry can cause the tool to become enabled.

The safe method is to read the agent first, edit what comes back, and send everything in `tools` that should survive, including each entry that disables a tool. This applies to updates that tighten permissions too, such as switching a toolset to `{"type": "always_ask"}` so that calls wait for approval.